Kenji, a data analyst at a market research firm, has recorded customer interviews. He wants them as text, then tagged by topic, rated for tone and condensed into short summaries. He has to decide which steps Zoom handles and which his team must build.

The implementation rule in the Scribe skill of the Zoom plugin for Claude divides the work. Zoom `scribe`, the file/storage transcription service, is for transcript generation. Sentiment, classification, QA scoring and summarization belong in one's own downstream pipeline, meaning the processing that runs on the transcripts afterward. The rule also says not to infer undocumented real-time or analytics endpoints from blog phrasing alone, because blog use cases do not expand the currently documented Scribe endpoint surface.

Kenji therefore uses `scribe` for the transcripts, and his team builds the tagging, tone rating and summaries.